**Q: Do I need to say the exact words "generate brand guidelines" to get the Brand Voice plugin to build guidelines for me?**

No, that phrase is one of several. The guideline-generation skill in Tribe AI's Brand Voice plugin for Claude Cowork is meant to be used on requests such as "generate brand guidelines", "create a style guide", "extract brand voice", "create guidelines from calls" or "analyze my sales calls for brand voice". Its description also lists "consolidate brand materials", "build a brand playbook from documents" and "synthesize a voice and tone guide". Two situations trigger it as well: uploading brand documents, transcripts or meeting recordings for brand analysis, and wanting to convert a discovery report (the output of the plugin's discover-brand skill) into actionable guidelines.